**Decision guide: using Claude's Intuit QuickBooks plugin**

The Intuit QuickBooks plugin connects Claude to work done in QuickBooks. Three questions help a QuickBooks user decide whether and how to use it.

*Does the task match what the plugin covers?* Anthropic's Claude changelog lists the supported work, which lines up with common needs as follows.

| If you need to | The plugin lets you |
|---|---|
| Sort transactions | Categorize QuickBooks transactions |
| Tie transactions to documents | Match them to invoices and bills |
| Check accounts against the bank's records | Reconcile accounts against bank statements |
| See financial figures | Pull profit and loss or cash flow |

*Should Claude ask before it changes anything?* That choice belongs to the user, who controls when Claude asks before making changes in QuickBooks. Under some settings, Claude makes changes without asking. Someone who wants to approve changes first should avoid those settings. Someone who is comfortable with Claude proceeding on its own can use them, knowing that changes may be made in QuickBooks with no question beforehand.

*What does it take to start?* Setup happens in the Plugins area of Claude. After opening Plugins, the user searches for QuickBooks, picks Intuit QuickBooks, and finishes by clicking Add.